A library software developer plans a Model Context Protocol (MCP) catalog search. His draft has the client announce which branch library it means in a first call, after which later searches leave the branch out and rely on the server to remember.

The first and most preferred design principle of SEP-2575, "Make MCP Stateless" (created 2025-06-18), points the other way. Whenever possible, a request must be self-contained: it provides all the information the server needs to process it, without relying on state from previous requests. Applied to his draft, every search carries the branch along with the query, so the server can handle it with no memory of earlier calls. The SEP is a Final historical record of the accepted design, and the current MCP specification and changelog define the authoritative requirements.